**Perfect scores, and most of the bill is reasoning**

Elena's scheduling agent for a dance studio chain passes every test with room to spare. Caching is already on, and her usage logs show that thinking and tool calls dominate her Claude API cost.

With headroom in the eval, effort and model selection come into play. She should lower effort first, set through `output_config`, as in this Python request fragment:

```python
"thinking": {"type": "adaptive"},
"output_config": {"effort": "medium"},
```

After that, she can drop a model tier and re-sweep effort, meaning test the effort levels again on the new model. The goal is the cheapest tier that still clears her quality bar.

This is always a direct capability trade, because effort and model change what the model can do. Elena should step down one notch at a time, rerun the eval after each step, and compare cost per completed task.